Two kinds of recorded traffic from a software-testing service refuse to replay on Claude Fable 5.2 over the Claude API: sessions where the agent clicks through a web app, and sessions where it consults a different model for advice. The team wanted to learn how often these sessions invalidate earlier reasoning.

Both failures are request rejections. On Claude Fable 5.2, a `computer_20251124` tool returns a 400 on platforms other than Amazon Bedrock, and so does an advisor other than `claude-fable-5-2` or `claude-mythos-5-2`. Unlike a non-default `temperature`, these can't be converted away in a captured request.

To measure preserved-thinking breaks (replayed `thinking` blocks that no longer match the conversation before them) for this traffic, the team replays it on the model it currently runs. That works only if the current model runs the check, which applies solely to models with preserved thinking.